**bedrock-runtime, EFS for my customers: supported models, and where do I begin?**

On Amazon Bedrock (bedrock-runtime), you can offer Enterprise Frontier Safeguards (EFS) to your customers with Claude Fable 5.2, Claude Fable 5.1 and Claude Fable 5, and no other models. Support runs through the Messages API and is in beta. EFS is the arrangement in which eligible customers' safety data is stored in a bucket held by you or by them.

Begin with the setup steps written for Amazon Bedrock. The main EFS setup procedure is for Claude Platform, whereas Bedrock has its own steps for applying and for setting EFS up. Your company needs Anthropic's approval before offering EFS.